An operations coordinator tracks supplier requests in a sprawling spreadsheet. She wants a proper internal dashboard, but she isn't a front-end developer and the engineers have a long queue. She asks whether any company has let people like her build such things themselves.

Shopify has, using Claude Code. Anthropic's case study reported that Shopify employees, engineers and non-engineers alike, used Claude Code to build and deploy internal tools, creating sophisticated applications in minutes rather than days. It also reported that employees who weren't front-end developers could build professional interfaces and workflows that previously required specialized expertise. One condition shaped that result: Shopify's Andrew McNamara said Claude Code integrates directly with Shopify's platform for standing up tools, and the case study credited this integration with helping spread tool creation across the company.